**Getting a long report onto slides**

A market researcher named Tomás has just finished a lengthy study on commuter habits, and his director wants slides from it. His usual method is to retype passages from the report into text boxes and then fix the formatting by hand.

In Claude for PowerPoint, the add-in that puts Claude inside PowerPoint, Tomás can give Claude the report itself. The plus button is the control for uploading reference files. A research report works, and so does a data export or an internal analysis. After the upload, Claude pulls the relevant information out of the file and places it into properly formatted slides. Tomás clicks the plus button, selects his study, and tells Claude what the slides should cover.